**`inline-tools-2026-09-15`: three steps to carry tool changes over**

`inline-tools-2026-09-15` is the beta header that lets tool changes from mid-conversation `role: "system"` messages persist after Claude API compaction (beta, `compact-2026-09-04`) summarizes them, on models such as `claude-opus-5-5`.

1. Send it on the compaction request, and the returned block records the changes in `tool_changes`.
2. Return the block unmodified.
3. Send the header on every request that includes the block.

It does nothing for the rest of those system messages. Their text instructions and per-message effort levels stop applying once they are summarized with the surrounding turns.